**Access Transparency in EFS workspaces**

Access Transparency turns on permanently for a workspace created with Enterprise Frontier Safeguards (EFS) on Claude Platform. It is one of the changes that EFS makes to a workspace, and it cannot be switched off there afterward. EFS also comes with a rule against protected health information. A platform that is about to create a workspace linked to a customer should review both that rule and what EFS changes before going ahead.